# Session and thread lifecycle events in Claude Managed Agents on Amazon Bedrock

A Claude Managed Agents session on Amazon Bedrock reports its progress as server-sent events from the beta endpoint `GET /anthropic/v1/sessions/{session_id}/events/stream`. Some of these events carry the conversation. Others describe the state of the session and of its threads.

## Thread status

A session can have child threads, each created under a parent thread. Four events describe the state of a thread:

| Schema | Meaning |
|---|---|
| `BetaManagedAgentsSessionThreadStatusRunningEvent` | The thread has begun executing. |
| `BetaManagedAgentsSessionThreadStatusIdleEvent` | The thread has yielded and is awaiting input. |
| `BetaManagedAgentsSessionThreadStatusTerminatedEvent` | The thread has terminated and will accept no further input. |
| `BetaManagedAgentsSessionThreadStatusRescheduledEvent` | The thread hit a transient error and is retrying automatically. |

All four appear on the thread's own stream. When the thread is a child, the event is also cross-posted to the primary stream, so a client that reads the primary stream sees the status of the children.

## Configuration changes

`BetaManagedAgentsBedrockSessionUpdatedEvent` follows a session update that changed at least one field. The changed configuration takes effect from the next turn.

## Usage

`BetaManagedAgentsSessionUsageEvent` arrives periodically. Each one is a snapshot of the session's cumulative usage and its tracked list cost, so the figures are running totals for the session.

## Deletion

When a session has been deleted, the stream delivers `session.deleted`. The event has three fields: `type`, `id` and `processed_at`, a date-time that records when the deletion happened. It terminates any event stream that is active, and the service emits nothing further for that session.